**Can the change ticket be closed?**

After a Kubernetes update at a toy manufacturer, the pod list shows a mix: an old pod is still running, and a new one isn't Ready. Claude still answers questions about parts stock, so the on-call engineer is inclined to mark the work as done.

It isn't done. A change to a Claude Enterprise MCP tunnel on Kubernetes is complete only when no old pod is left and each new pod is Ready, which means connected to Anthropic. The pods are listed with:

```bash
kubectl -n mcp-tunnel get pods -l app.kubernetes.io/component=gateway
```

If the new pods don't become Ready, the rollout has stalled, and whatever stalled it has to be corrected immediately. The old pods that remain serve only until they restart, so the working answers he sees now depend on pods that can't be relied on to last.